A sailing school's passage-planning agent asked the school's own code for boat availability just as it ran out of allowance. The developer returned the answer, saw it accepted, and waited for a reply that never came.

That behavior is intended in Claude Managed Agents (beta). A session at its budget, the hard cap on spend at public list rates, still accepts events that settle work in progress, including `user.tool_result` and `user.custom_tool_result`. The result is recorded, but it triggers no new model request, and the session stays paused at its budget. Delivering the pending answer is therefore allowed, yet it does not carry the agent past the cap. To get the plan finished, the school sends a session update that sets `max_list_cost` strictly above the consumed list cost, or removes the budget irreversibly. The work that the budget paused then resumes automatically.